Before sitting down to build an agent, Kwame, founder of a solar-installation quoting tool, makes a checklist. What must be ready, where does his credential go, and how much will trial runs cost?

The README for launch-your-agent, the Claude Code skill in anthropics/launch-your-agent that builds on Claude Managed Agents, lists two requirements. The first is Claude Code, installed and signed in. The second is an Anthropic API key for his own account, which is where the skill launches the agent. He does not need the key in advance: he creates it during the flow at platform.claude.com → API keys. The key goes into a local `.env` file and never into the chat, so he should not paste it into the conversation. On price, the README says, "Runs cost cents."